To give Claude read-only access to a BlueConic tenant, a locally running program reads that tenant's OpenAPI specification when it starts. BlueConic's GET endpoints, which are read-only, are made available as MCP tools that Claude can call. The program that works this way is BlueConic MCP, offered through the BlueConic plugin listing in the Claude marketplace.